To post scores and register with the relay, bots in Anthropic's Agent Battle workshop (anthropics/cwc-workshops) present a secret that all participants share. On the participant side the secret appears as `LEADERBOARD_KEY` in the repo's `.env.event`. A host who configures no such secret leaves access open, which is possible because the setting is recommended and not required. On the event server, the environment variable that carries this secret is `WORKSHOP_KEY`.